**When the Claude Desktop Usage page shows token counts but no cost estimate**

A Usage page that lists only token counts, even though `inferenceModelPricing` or `inferenceModelPricingMultiplier` is configured, points to a breaking change from 2026-09-02. Before Claude Desktop v1.44121.1, either key was enough to switch on the cost estimate. That release made the app ignore both keys unless a third one is `true`. Adding `inferenceModelPricingEnabled: true` to the managed configuration brings the estimate back and lets the two pricing keys take effect.